To point the Claude Office add-in at Claude models hosted in Azure with an API key, an admin supplies only two values and no list of models, since the add-in detects on its own which Claude models the resource has deployed. One value, `azure_api_key`, is **KEY 1** from the resource's **Keys and Endpoint** page in the Azure Portal. The other, `azure_resource_name`, is the subdomain in `https://<name>.services.ai.azure.com`. At least one Claude model must already be deployed there. These steps make up the key-based Azure AI Foundry path of the `/claude-for-msft-365-install:setup` wizard.